Two values matter after a short-lived upload to the Claude Files API: the ID for referencing the file in messages and the time it expires. This Go code (SDK 1.65.0 or later, no beta header) obtains both for a PDF that expires 86,400 seconds after upload:

```go
report, err := os.Open("report.pdf")
if err != nil {
    log.Fatal(err)
}
defer report.Close()

temporary, err := client.Files.Upload(ctx, anthropic.FileUploadParams{
    File:             anthropic.File(report, "report.pdf", "application/pdf"),
    ExpiresInSeconds: anthropic.Int(86400),
})
if err != nil {
    log.Fatal(err)
}
fmt.Println(temporary.ID, temporary.ExpiresAt)
```

They are `temporary.ID` and `temporary.ExpiresAt`. Messages referencing the file fail once it expires, though expiry isn't a guaranteed-deletion control.